**`smart_reports_enabled` (Compliance API settings update)**

`smart_reports_enabled` records a change to the setting that turns on Smart Reports, which are reports on how the organization uses Claude. The entry is part of the `updates` array of a `ClaudeOrganizationSettingsUpdated` activity from `GET /v1/compliance/activities`. Its `current_value` and `previous_value` are optional booleans that can be null. A null `previous_value` has a specific meaning: the organization had not set the setting, so the plan default applied.